"Build good habits for working with AI" belongs to the Claude Academy course AI Fluency for Scientists (beta). It teaches seven habits that apply to any task and any AI tool. Its premise is that how a person works with an AI affects the result as much as what they ask for. The habits bring better results while the thinking and the decisions stay with the scientist.